**Q: I want to move from Claude Pro to a Team plan, but I originally subscribed on my iPhone. Can I convert it directly?**

No. If you signed up for Claude Pro, Max or Ultra through the Apple App Store, you can't upgrade to a Team plan in place. The order matters: first cancel your iOS subscription through your Apple ID settings, and then start the Team upgrade. If you want money back for the App Store subscription, you have to request that refund from Apple directly at reportaproblem.apple.com, because Claude's Support team can't access or refund App Store charges. Apple decides those requests at its discretion.